**Adding the wait tool mid-conversation would change my `tools`. Must I do that merely to report an error with `status: "failed"`?**

No. On the Claude API, the first result of any tool that your application runs can carry `status: "failed"` or `status: "completed"`, and that call doesn't need the wait tool. Both values end the call, so your `tools` list can stay unchanged.

The wait tool (`{"type": "wait_20261101", "name": "wait"}`) lets Claude wait for a slow async call. It's required when `messages` contain a running result (`status: "running"`) or a late result, even after every call has ended. If you expect those, declare it on the conversation's first request, because adding it later affects prompt caching and preserved thinking. A `failed` result needs non-empty text as its `content`.